**Approving a command several minutes later**

A reviewer steps away, returns, and approves a shell command that the agent requested earlier. With async tools enabled on the Claude Managed Agents (beta) session, the agent wasn't held still in the meantime, because an approval holds back only that one call. Whatever state the shell had at request time may have changed by the time the decision is sent. Any client written to confirm `bash` calls needs to plan for this when it adopts async tools.